Filtering Claude API stream events by hand takes two checks before any text is reached: the event type and then the delta type.

```typescript
if (
  event.type === "content_block_delta" &&
  event.delta.type === "text_delta"
) {
  process.stdout.write(event.delta.text);
}
```

The Anthropic TypeScript SDK has a shorter route on the stream returned by `client.messages.stream()`. A listener that is handed only the delta string needs neither check, and it is registered with `stream.on("text", ...)`:

```typescript
stream.on("text", (text) => process.stdout.write(text));
```